Dev wanted shorter paths in his team's plugin catalog, so he declared a shared base folder once with `metadata.pluginRoot` and wrote each plugin's location relative to it. The catalog loads for his finance colleagues, but the plugins don't appear.

Claude Desktop on 3P doesn't add `pluginRoot` to a plugin's path when it reads a marketplace's `marketplace.json`. Plugins whose paths depend on that setting end up missing from the **Plugins** page.

Each plugin's `source` needs to be `./` followed by the full path from the repository's root, using forward slashes:

```json
{
  "name": "expense-policy",
  "source": "./plugins/expense-policy",
  "description": "Answers questions about Acme travel and expense policy"
}
```

Dev rewrites every `source` this way, spelling out the `plugins/` folder in each one.